**Q: What should my Compliance API client expect if our encryption key becomes unusable? I'm writing error handling for local session transcripts on Claude Enterprise.**

Handle a 503 Service Unavailable response from the messages endpoint. Local session transcripts come from sessions that ran on users' machines, and in a Claude Enterprise organization with customer-managed encryption keys (CMEK), they're encrypted with your key. When that key can't be used, the messages endpoint returns the 503 in place of transcript content.

Listing behaves differently: session metadata is still listed. A successful list call therefore doesn't show that your client can read the transcripts, so treat the two steps separately.